**Q: I'm writing a polling loop for dreams in the Claude API. Which statuses exist, and on which ones can I stop polling?**

A dream in the beta Dreams API is an asynchronous job that uses past sessions to produce a reorganized memory store. Its status, typed as `BetaDreamStatus`, says where it is in its lifecycle and takes one of five values: `pending`, `running`, `completed`, `failed`, or `canceled`.

Three of them are final: `completed`, `failed`, and `canceled`. Once a dream has one of these statuses, its status doesn't change again, so a loop that waits on status can stop there. If your loop also records token usage, note that the counts can keep changing after a cancel.